What a Plugin is called, who created it and when it was last updated can all be read from one Claude API response. In a sample, `name` is `code-review-helper`, `display_name` is `Code Review Helper`, `manifest_version` is `1.2.0`, `marketplace_id` is `marketplace_01HxQ3v9KpZ2mTn8RwLc4Ys7`, and `owner` is `{"type": "organization"}`. The `created_by` object holds `email_address`, `user_id` and a `type` of `user_actor`. The fields `id`, `description`, `created_at` and `updated_at` appear too, and the object's own `type` is `plugin`. Claude Enterprise organizations receive this 200 response from Get Plugin, `GET /v1/organizations/plugins/{plugin_id}`, in the Plugins API.